**Q: What sort of content will claude-md-improver suggest adding to my CLAUDE.md?**

Only targeted additions. In its Targeted Updates phase, the claude-md-improver skill from the CLAUDE.md Management plugin (anthropics/claude-plugins-official) tells Claude to focus on genuinely useful information for CLAUDE.md, the file that gives Claude Code project context. It names five kinds:

- Commands or workflows discovered during analysis
- Gotchas or non-obvious patterns found in code
- Package relationships that weren't clear
- Testing approaches that work
- Configuration quirks

The skill's own example falls into the first category: a build command was missing, which caused confusion about how to run the project, so the proposal adds a Quick Start section with `npm install` and `npm run dev`. Proposals come after the quality report, and the user is asked to confirm before anything is updated.